**Q: Small text on my screenshots is hard to make out. Does the `computer_20251124` tool in Claude's beta Messages API have any way to get a closer look at the screen?**

Yes. In the beta Messages API (`POST /v1/messages`), the `computer_20251124` version of the computer use tool has an optional boolean field named `enable_zoom`. It sets whether to enable an action that takes a zoomed-in screenshot of the screen. Add it to the tool definition next to the required fields:

```json
{
  "type": "computer_20251124",
  "name": "computer",
  "display_height_px": 768,
  "display_width_px": 1024,
  "enable_zoom": true
}
```

This field belongs to the single computer tool. The computer toolset, `computer_toolset_20260801`, has no `enable_zoom` field and controls zoom through `configs.zoom.enabled` instead.